The `amount` field in the Claude Enterprise Spend Limits API is a decimal string expressed in minor currency units, such as cents. Every other monetary value on that API follows the same convention, as do the monetary values on the Usage and Cost Analytics API. This Python SDK call therefore gives the member a $750 limit when the currency is USD:

```python
client = anthropic.Anthropic()

spend_limit = client.beta.organization.spend_limits.set(
    scope={"type": "user", "user_id": "user_01AbCdEfGh"}, amount="75000"
)
```